**Sending 720p, webinar 1080p and noise suppression on the web**

Receiving a 720p stream carries no SharedArrayBuffer condition on Chrome, Firefox, Safari, Edge, iOS/iPadOS or Android, but sending one does. The same goes for 1080p video shown to webinar attendees and for background noise suppression. All three are marked as supported on every one of those six platforms, yet only when COOP/COEP headers are turned on so that SharedArrayBuffer is available. The Zoom plugin for Claude, a partner-built plugin in anthropics/knowledge-work-plugins, lists this condition in its browser support reference for the Zoom Meeting SDK for Web.